A port that keeps the architecture and data structures and changes only the language is mechanical enough to be turned into templates. That kind of port is called a structure-preserving migration, and it is the default case for the Claude Code Migration Kit (anthropics/code-migration-kit-with-claude-code). The default carries a warning for projects that also redesign the code during the move: some of the kit changes for them, and one part of it is no longer valid.